Bringing an older self-hosted Claude Managed Agents release back on Kubernetes takes two charts in sequence, server first and sandbox only once the server deploy succeeds. Work from the top directory of the old release's archive. The sandbox step repeats per environment, with the release name, namespace and values file changed to match. Autoscaled deployments are an exception, since stopped servers stay stopped after the usual command. Both charts go out with `helm upgrade`:

```bash
helm upgrade cma-server kubernetes/server/chart --namespace cma-server -f cma-server-values.yaml --wait
helm upgrade cma kubernetes/chart --namespace cma -f cma-values.yaml --wait
```